Tracing one family through census records takes dozens of lookups, and a genealogy service written in Go watches its conversation with Claude swell with old results. The developer's patch drops the earliest messages, which also discards names found early on.

A summary fits better than deletion, and the tool runner in the Claude API's Go SDK can arrange one. This runner (`BetaToolRunner`, beta) drives the tool use loop automatically, and its `CompactBeforeNextTurn` method replaces the conversation history with a summary:

```go
runner.CompactBeforeNextTurn(anthropic.BetaCompactionConfigUnionParam{})
```

In this line `runner` is the value returned by `client.Beta.Messages.NewToolRunner`, and the argument is an empty `anthropic.BetaCompactionConfigUnionParam{}`. The method depends on a beta of its own: put `anthropic.AnthropicBetaCompact2026_09_04` in `Betas`. The service can then remove its message-trimming code and call the method when it wants the history summarized.